An hour after the IT department announced new proxy settings, Jonas, a mobile developer, still sees his local Code tab session in Claude Desktop behaving as before. The app has been open since Monday, and he has kept working in the same session all week.

His administrator changed the proxy variables in the `env` block of Claude Code's managed settings, an option that needs Claude Desktop v1.44121.0 or later. Applying such a change takes two actions from each developer:

1. Quit Claude Desktop and reopen it.
2. Start a new local session.

Jonas needs both steps, in that order. Administrators who update `HTTPS_PROXY`, `HTTP_PROXY`, or `NO_PROXY` for Desktop local sessions should include these instructions in their announcement, so that developers know to restart the app and begin a fresh session.